**Customizing the list of models in `/model`**

Choosing which models the `/model` picker shows, in what order and under what labels, is possible through a setting in Claude Code. A custom list may follow the built-in lineup or take its place, and its entries may use any id spelling, Vertex/Bedrock ids included. The setting is `modelPicker`, and it first appeared in Claude Code 2.1.243.